The `error_code` value, nested at `error.details.error_code`, is what to look for after the Admin API refuses a request for Enterprise Frontier Safeguards (EFS, beta) customer-owned storage. It is part of the response body. With the `ant` CLI, that whole body is printed. With an Anthropic SDK such as Python, TypeScript, or C#, the call fails with an error, and the error's text holds the whole body.